Any workload in a Microsoft Entra tenant can request tokens for the shared Claude API audience, and that worries the developer of a marina's berth-booking assistant. His Container Apps service should be the one allowed in, not the test VMs running beside it.

The `match` block of a federation rule in Anthropic's Workload Identity Federation makes that distinction. For an Azure managed identity with v2.0 tokens, it checks the identity's object ID and the tenant ID:

```json
"match": {
  "audience": "<APP_ID>",
  "claims": {
    "oid": "9f8e7d6c-1a2b-3c4d-5e6f-...",
    "tid": "<TENANT_ID>"
  }
}
```

`oid` is the managed identity's **Object (principal) ID**, and `tid` is the tenant ID. `audience` holds the client ID of the audience app registration and must equal the token's `aud` exactly. A tight `oid` match limits which identities can exchange a token, so tokens belonging to the test VMs' identities don't satisfy this rule.